**Q: TypeScript Claude Agent SDK: can I raise the effort level on a session that's already running? I know the `effort` option, but that's passed at startup.**

Use `applyFlagSettings()`, a TypeScript-only method that applies settings at runtime. Call it on the object `query()` returns for a session started with streaming input:

```typescript
await session.applyFlagSettings({ effortLevel: "high" });
```

The key here is `effortLevel`, not `effort`. The method takes settings file keys rather than fields of the options object, so a name that works in `Options` isn't necessarily the one to pass. Check the `applyFlagSettings()` entry in the TypeScript reference for the schema and for which keys take effect mid-session before relying on one.